**`data.custom_fields` on an Asana task**

`data.custom_fields` is the part of a `PUT /tasks/{gid}` body that sets custom field values on an Asana task. It maps a field's gid, its string identifier, to a value:

```
{"{field_gid}": value}
```

The value may be a string or number, the `gid` of an enum option, or `null`, which clears the field. A field's `enum_options` are returned by `GET /custom_fields/{custom_field_gid}`. The asana-api skill in Anthropic's claude-tag-plugins repository documents both calls.